Samir's reminder bot emailed a nudge to someone who had joined the organization months earlier. He had assumed that asking the Claude API for invitations would return only the ones still awaiting an answer, so his bot treated every result as outstanding.

That assumption was the bug. When the `statuses[]` query parameter is omitted, the List Invites endpoint, `GET /v1/organizations/invites`, returns `pending`, `accepted` and `expired` invites alike. An unfiltered call is not a list of open invitations. To get just the outstanding ones, Samir has to ask for them by status:

```
/v1/organizations/invites?statuses[]=pending
```

For a separate job that tallies invites in all three states, he leaves `statuses[]` off on purpose and reads the `status` field of each invite.